**From pages of country data to a five-item list**

GDP figures, unemployment rates and labor force numbers filled the raw tool output, but none of them reached the user's answer. What the user got was five numbered countries with their populations and a few summary sentences noting that together they account for about 3.71 billion people. The application passed the full Wolfram Alpha LLM API text back unfiltered, so the selection was Claude's. This exchange is the population example in the Claude Cookbook's Wolfram Alpha recipe, published April 3, 2024, where the Python code sets `MODEL_NAME` to `claude-haiku-5-5`.